It is Oluwaseun's first week as a sales development rep. He has just installed a plugin that lets Claude work with his company's website visitor data, he has signed in, and now he is staring at an empty chat box, unsure what to send first.

The Leadfeeder plugin for Claude gives new users a specific opening line to type:

```
Set up my Leadfeeder brief
```

This runs a 30-second readiness check, which is the job of the plugin's Getting Started skill. The check comes first because it confirms things that later requests draw on, including that the account is configured and that website visitors are actually being tracked. Once it has run, Oluwaseun can describe what he wants, such as a brief on today's visitors, and Claude picks the right skill.